**First time installing an MCP tunnel for Claude Enterprise. Setup rejected my CA as not usable, and I've got a new one ready. Which part do I redo?**

On a first install, go back to the certificate setup for your deployment method, Helm or Docker Compose, and repeat the part called **Your own CA** using the new certificate authority (CA). Make sure the new CA meets the requirement that followed `the CA that you supply is not usable` in the error message. A tunnel holds two CAs at most, so if no install uses the refused CA, have an Owner in claude.ai revoke it before the new one is added.